Neither product's profitability changed, yet a product manager sees the company's overall gross margin slip from 50% to 48%. She needs to explain to her vice president how that can happen.

Rate/mix decomposition, described in the variance-analysis skill of Anthropic's finance plugin (repository anthropics/knowledge-work-plugins), analyzes blended rates across segments with different unit economics. The subscript i marks each segment.

```
Rate Effect = Sum of (Actual Volume_i x (Actual Rate_i - Budget Rate_i))
Mix Effect  = Sum of (Budget Rate_i x (Actual Volume_i - Expected Volume_i at Budget Mix))
```

The rate effect captures changes in each segment's own rate, and the mix effect captures changes in the proportions between segments. The skill's example fits her case: Product A earns a 60% margin and Product B earns 40%. A budget mix of 50% A and 50% B blends to 50%, while an actual mix of 40% A and 60% B blends to 48%. The mix effect explains 2pp of margin compression.